**Answering Claude Code menus with the mouse**

Answering a permission prompt or picking from the `/model` list can be done by clicking the option you want; a second click or the keyboard covers the case where the first click doesn't register a choice. Where a menu allows several answers, each click turns an option on or off, nothing is confirmed until you click submit, and a free-text row accepts typing after you click it. This mouse support belongs to the fullscreen rendering research preview of the Claude Code CLI.